Reviewing logs from a pottery studio's booking chat, a developer spots the same pattern at the top of every conversation: an empty comparison result and zero tokens read from the cache. He opens a bug titled "caching broken on hello."

The bug can be closed. With cache diagnostics on the Messages API, the first turn opts in by sending `previous_message_id: null` inside the `diagnostics` object. No earlier message exists to compare with, so the response's `diagnostics` field is always `null` on that turn. `usage.cache_read_input_tokens` is normally zero as well, because the prompt cache is being written at that point and not read.

No troubleshooting is needed. Interpretation starts on the second turn, once the first response's `id` has been passed as `previous_message_id`. A log filter can simply skip the turns whose `previous_message_id` was `null`.